**I remember the 1M token context window going out of beta for all Claude models in March 2026. Am I right?**

Only for two of them. On March 13, 2026, the 1M token context window left beta for Claude Opus 4.6 and Claude Sonnet 4.6. On those models it came at standard pricing, and requests over 200k tokens worked automatically with no beta header.

Claude Sonnet 4.5 and Claude Sonnet 4 were not part of that change: their 1M window stayed in beta on March 13, 2026. It never graduated on those two models, because Anthropic retired that beta on April 30, 2026, after which requests exceeding the standard 200k-token context window returned an error.